**Handling a response that asks for three shell commands**

Imagine a Claude API response from `claude-opus-5-6` that contains three command requests, each in its own `tool_use` block. The application executes the first, then the second, then the third, keeping the sequence in which they appear and using a single bash session for all three. It collects the outputs and sends them back together in a single `user` message, without splitting them across messages. This is the rule for multiple calls to the bash tool, `bash_20250124`, however many arrive in one response.